**Architecture decision record: where our backend gets events for Claude Managed Agents sessions**

*Status.* Accepted.

*Context.* We are building a new backend whose Claude Managed Agents sessions are created with async tools, the setting that lets the agent keep working while tool calls run. The first proposal was to wake a handler only on the `session.status_idled` webhook and answer whatever was waiting.

*Problem.* With async tools, a session remains `running` for as long as other work can continue. A call that needs our answer may produce no `session.status_idled` webhook and no `session.status_idle` stream event at all. A handler that depends on webhooks alone can leave that call unanswered without knowing that it exists.

*Options.* A client that relies on webhooks must add one of two things:

- Keep an event stream open for the session.
- List the events of sessions whose status is `running`, as well as reacting to webhooks.

*Decision.* We keep a stream open, since a long-lived service is already part of the design.

*Consequences.* The end of a stream cannot be read as the end of a turn. Some of our tools take a long time, and after several minutes with no event, as during one long call, the server can close the stream and report no error. The service reconnects in that case and after any drop. It stops only under the idle-break gate, which async tools leave unchanged: an idle with `requires_action` means keep reading, and any other idle means stop. Tool calls are answered when their own events arrive, never in response to an idle.